An organization administrator writes a cleanup script to switch off a rule that lets an outside OIDC identity obtain Anthropic tokens. She plans to authenticate with the Admin API key she already has on hand, but that credential is the wrong kind: the Claude API's Archive Federation Rule endpoint does not accept Admin API keys.

`POST /v1/organizations/federation_rules/{federation_rule_id}/archive` requires an OAuth access token carrying the `org:admin` scope. There are two ways to get one. She can sign in from the command line:

```bash
ant auth login --scope org:admin
```

Alternatively, the token can come from a workload identity federation rule, which mints OAuth access tokens for an external identity. Whichever route she takes, the `org:admin` OAuth token goes in the `Authorization: Bearer` header in place of the Admin API key.